Ilia Pankratov, CEO of the creator growth platform ChatPlace, described an access problem in Anthropic's case study of his company. The AI tools that could theoretically help creators required extensive prompt engineering, the skill of writing effective instructions for a model, and most creators didn't have time to develop it. "Few people understand how to do this well," he said of the coaches, nutritionists and beauty bloggers ChatPlace serves. His team counted access as AI's second failure for creators, after voice.